An operations engineer at a logistics firm wants his end-of-session backup script to talk only to ordinary web and SSH remotes, yet some hosts already carry a stricter list that he must not overwrite. The script is a `post-session` hook on a Claude Code self-hosted runner, the process that executes cloud sessions on your own infrastructure (public beta on Team and Enterprise plans). One line near the top handles both cases:

```bash
export GIT_ALLOW_PROTOCOL=${GIT_ALLOW_PROTOCOL:-https:http:ssh}
```

With no existing value, the line limits git to HTTPS, HTTP and SSH remotes. If the runner's environment already sets a non-empty `GIT_ALLOW_PROTOCOL` list, the script keeps that list. A host whose runner starts with `GIT_ALLOW_PROTOCOL=https:ssh` therefore keeps those two protocols, while the other hosts get `https:http:ssh`.